**How much preview bookkeeping does each SDK take over?**

Assembling a live preview in Claude Managed Agents (beta) involves two jobs: placing each text fragment in the right content block, and associating it with the right event. In Go, Java, Ruby, and C#, the SDK does both, tracking the block `index` and the event `id` (written `Index` and `ID` in Go and C#). In Python, TypeScript, and PHP, it does the block job only. The component responsible in each language is the SDK accumulator helper.